**Q: Does anything in employment-legal run on its own, or only when I type a command?**

Both kinds exist. Anthropic's Employment Counsel Plugin (`employment-legal` in anthropics/claude-for-legal) distinguishes interactive skills, which run when you invoke them while working a matter, from scheduled agents, which run on a schedule.

Its scheduled agent is leave-tracker, whose default cadence is weekly on Monday. The agent watches open leaves that have hard legal deadlines:

- FMLA leave
- State equivalents such as CA CFRA and NY PFL
- USERRA leave
- ADA leave as an accommodation

It fires decision-point alerts before those deadlines are missed. The README describes scheduled agents as being "for what moves while you're not looking."